A detection engineer wrote a rule to flag chat attachments that carry a sensitivity marking, and it fires on files that have none. His rule reads the `purview_sensitivity_labels` field of the Claude Compliance API's chat file metadata, which reports Microsoft Purview sensitivity labels, and it triggers whenever `type` is `found`.

The mistake is that `found` alone does not mean the file had a label. A `found` result can come with an empty `labels`, and that combination is the only one meaning the file had no label. A rule that looks for labeled files must test the entries of `labels` and not only `type`. He also adds a branch for any `type` that his code does not recognize, treating it as an answer that is not known.